Invites for several roles can be fetched from the Claude API in one request: list each role, and any invite whose `role` field matches at least one of them is included, since the values combine with OR. The repeatable query parameter that does this is `roles[]` on `GET /v1/organizations/invites` (List Invites, beta organization API). Be aware that Console and API organizations accept one set of role names while Claude Enterprise organizations accept a different set.